**Order of `status_running` and `workflow_run.status_idle`**

`workflow_run.status_running` and `workflow_run.status_idle` alternate for a dynamic workflow run in Claude Managed Agents (beta), since a run can pause and resume more than once. The sequence doesn't always open with `status_running`. During a pause caused by the session's budget, a model request already in flight can start a new run. That run might get `workflow_run.status_idle` as its first status event, with no `status_running` before it.